For Claude Platform on AWS, the offering that Anthropic operates and AWS Marketplace bills, data handling is split between two companies. Anthropic acts as the data processor for inference inputs and outputs. AWS processes billing and identity metadata under the marketplace model. Any customer who uses Claude through Claude Platform on AWS is subject to Anthropic's data use terms, published at https://www.anthropic.com/legal.